# Decision guide: should you set `forceRemoteSettingsRefresh` for Claude Code?

Claude Code fetches server-managed settings, the policy published by a Claude for Teams or Claude for Enterprise Owner, when it starts. The `forceRemoteSettingsRefresh` setting makes Claude Code exit in failure cases where a session could otherwise run without that policy.

**Start with what Anthropic already enforces.** On a Team or Enterprise claude.ai login saved by the CLI or the VS Code extension, your organization's settings are usually required before a session starts, and this overrides the ordinary launch behavior. A developer is blocked if their sign-in has expired, until they run `claude auth login`, or if Claude Code has neither the settings nor a recent cached copy. Messages containing `before a session can start` or `Your Claude session has expired` identify this requirement. It applies usually, not always.

**Then look at the remaining cases.**

| Situation | Default behavior |
| :- | :- |
| First sign-in at startup, no cache | Claude Code waits up to five seconds, and the developer might work before restrictions load. Settings that need security approval apply after approval. |
| No cache, fetch fails | A session that starts has endpoint-managed (device-deployed) settings only and warns that no remote policy applies. |
| Cache still valid, fetch fails | The cached policy applies, with a warning in interactive sessions and Claude Desktop's Code tab. |
| Cache expired, fetch fails | A saved Team or Enterprise login usually can't start. A session that starts can run without server-managed settings and warns that no remote policy applies. |

Plan on expiry 24 hours after the last successful fetch.

**Decide.** Set `forceRemoteSettingsRefresh` if you want Claude Code to exit in the second and fourth rows. For the second row, an endpoint-managed source must be the one that sets it.